For geocoding with TomTom data in Claude, the tool to look for is `tomtom-geocode`, and for reverse geocoding it is `tomtom-reverse-geocode`. Both come from the same place: the TomTom Maps MCP Server, which the Claude marketplace lists under the name TomTom Maps alongside its search, routing, traffic and map tools.